**Q: Is there an example project that lets me tag a Claude agent in a Linear ticket and have it answer right there?**

Yes. The Linear × Claude Managed Agents quickstart does this, and it lives in the `managed-agents/linear` directory of the anthropics/claude-quickstarts repository on GitHub. Claude Managed Agents are agents that Anthropic runs for you, with server-side sessions, sandboxed tools and an event stream that your app consumes. The quickstart is a bridge between Linear and one such agent. There are two ways to trigger it: `@mention` the agent in a Linear issue, or assign the issue to the agent. In either case the agent's reply comes back as a comment.